**Running Claude Code non-interactively with `-p`. Can the output stream, and what's the flag?**

It can. Claude Code 0.2.66, released on April 17, 2025, added streaming output to print mode, the non-interactive mode that `-p` selects. The option is `--output-format=stream-json`, used together with `-p`:

```bash
claude -p --output-format=stream-json
```

If you consume this from a script, note that two later releases touched print mode. Version 0.2.117 (May 17, 2025) made a breaking change in which `--print` JSON output began returning nested message objects. Version 1.0.17 (June 9, 2025) started emitting messages from sub-tasks in `-p` mode, identifiable by the `parent_tool_use_id` property.